**Q: What confidence labels can a `/customer-research` answer carry?**

There are four: High, Medium, Low and Unable to Determine. The customer-research skill in Anthropic's customer-support plugin instructs Claude to "Always assign and communicate a confidence level," so the label is both chosen and stated to the reader for every research answer. Unable to Determine covers cases where no relevant information turned up in any source or the question requires specialized knowledge the sources lack. These answer-level labels are separate from the ratings the skill gives its five source tiers, which include in-between grades such as Medium-High and Low-Medium.